**How long until the missed events sync after re-enabling?**

*We turned the Compliance API back on this morning after about two weeks off. New events are showing up, but nothing from those two weeks yet. Should I wait a day or so?*

Waiting won't bring them in, because no backfill exists. When Anthropic's Compliance API is re-enabled, Activity Feed recording picks up from that moment forward. For Claude Enterprise organizations, capture of local session transcripts also restarts from that moment. Activity and transcript content from your two weeks off were never captured and can't be recovered.

One category does show up from that period. If your organization is enrolled in Access Transparency, those events were still recorded while the Compliance API was off, and the Activity Feed returns them now.